Kwame, a cloud architect at an insurance broker, hasn't decided whether Vertex AI, Bedrock or an LLM gateway will serve the model for his Office deployment. He wonders whether the approval for reading mail has to wait for that decision, or whether each cloud needs a different one.

It doesn't have to wait. The consent command of the claude-for-msft-365-install plugin states that Claude for Outlook reads mail and calendar through Microsoft Graph, and that the Graph token stays in the user's Outlook client. The token is never sent to the gateway or to Anthropic. Because of that, the Graph consent is the same regardless of which cloud serves the model.

Kwame can have a Global Admin open the Outlook Graph consent URL from `/claude-for-msft-365-install:consent` and click Accept, and that approval doesn't depend on his choice of cloud.